**Q: I'm experimenting with dreaming in the Anthropic Go SDK. Can I pick whether a dream writes to a fresh memory store or modifies the one I pass in?**

Yes, from version 1.63.0 of anthropic-sdk-go onward. That release, dated 2026-08-10, added `output_behavior` to dream creation. The setting chooses between two outcomes: creating a new memory store, or updating the input store in place. Dreaming itself arrived in the Go SDK a month earlier, in version 1.57.0 (2026-07-10). So a project pinned anywhere from 1.57.0 through 1.62.0 has dreaming support but predates `output_behavior`, and it needs an upgrade to 1.63.0 or later to make that choice when creating a dream.